**More detail is always better, right? My CLAUDE.md for Claude Code is at 600 lines and growing.**

No, that length is likely working against you. The target for each CLAUDE.md file, the persistent instruction file that Claude Code reads at session start, is under 200 lines. A longer file has two costs. It uses up more of the context window, and it lowers adherence, meaning Claude follows the instructions less reliably. At 600 lines you're at three times the recommended size. Start by finding instructions that apply to only one part of the codebase and moving them into path-scoped rules, which load only when Claude works with matching files.